**Q: I messaged Claude Code through my chat bot and the terminal just says "sent". Where's the actual answer? Is something broken?**

Nothing is broken. Claude Code channels (MCP servers that push events into a running session, currently in research preview) can be two-way, like a chat bridge: Claude reads the incoming event and replies back through the same channel.

When Claude replies this way, your terminal displays the inbound message, the tool call and a confirmation such as "sent". The text of the reply is not displayed there. It appears on the other platform, so if you wrote to your bot in Telegram or Discord, look in that app to read what Claude answered.